**Five things one TestDino call confirms**

Is the user's PAT valid? Is TestDino connected? Which organizations can the user access, and which projects? Which modules are available for each of those projects? A single TestDino tool answers all five questions, covering PAT validation status, connection status, organization access, project access and per-project modules. The tool is called `health`. The list of what it confirms is given in `testdino-health`, a skill from the TestDino plugin in the anthropics/claude-plugins-community GitHub repository.